Before a company can apply, both its Anthropic account team and its AWS account team have to permit it. It also needs AWS CLI 2.42.0 or newer, an AWS account to carry its customers' traffic, and an AWS role allowed `sts:GetWebIdentityToken` and `sts:TagGetWebIdentityToken`. On the Anthropic side, the `ant` CLI must be signed in to an organization as an Organization Admin. Together these are the requirements for offering Enterprise Frontier Safeguards (EFS) to end customers as a platform on Amazon Bedrock.